**Noticing new child threads in Managed Agents on Amazon Bedrock (beta)**

A client watching a Managed Agents session on Amazon Bedrock can learn about each new child thread as it comes into existence, because the announcement goes to the parent thread's output stream. The purpose is to make child creation visible to anyone who observes the session. The event that carries this announcement has the type `session.thread_created`.